**Q: My export from Claude Desktop on 3P dropped attachments from several chats. Can I import a better export on top and have the files appear?**

Not on top. A later import doesn't add files to a session that is already on the device. To get attached or output files that an earlier export left out of chats or tasks, make a new export, delete the affected sessions on the new device, and import the new file. The sessions come back with their files. Deleting removes anything you added to them since the import, so save what you need first.

Use these steps only when the export omitted the files. If the new device had little free disk space, free some up and import the same file again instead.